An office manager at a plumbing firm was asked to make an inventory of everything the team's bookkeeping add-on in Claude came with, so nothing would be forgotten when the firm switched.

The plugin in question appears in the Claude marketplace as "[Retiring] Intuit QuickBooks", and it includes six skills, each a named capability for one kind of task:

- `analyze-payroll-cost`
- `business-health-check`
- `chase-overdue-invoices`
- `email-to-estimate-invoice`
- `industry-benchmark`
- `lending`

The list matters because the connector leaves the directory on Dec 22, 2026 and stops working in January 2027. Its listing tells users to connect Intuit QuickBooks, or Intuit Accountant Suite [Beta] if they are accountants, then move their automations and skills over before disconnecting the old connector.